**I assumed the Zoom plugin's Windows transcription example saves every caption line that comes in. Is that what it does?**

No, it saves only the final ones. The Zoom Video SDK for Windows live transcription example, part of the partner-built Zoom plugin in anthropics/knowledge-work-plugins, registers a lambda through `TranscriptionManager::SetMessageHandler`. `TranscriptionManager` is the example's wrapper class, and it hands the lambda a `TranscriptionMessage` struct for each message. The lambda is the place to process captions, such as writing them to a file or analyzing them, and it calls `SaveTranscript` only when `msg.isFinal` is true:

```cpp
m_transcription->SetMessageHandler([](const TranscriptionMessage& msg) {
    // Process transcription (e.g., save to file, analyze)
    if (msg.isFinal) {
        SaveTranscript(msg.speakerName, msg.text);
    }
});
```

The manager sets `isFinal` when the message type is `ZoomVideoSDKLiveTranscriptionOperationType_Complete`.